Every morning a security operations analyst opens a queue of alerts too long to sort by hand, and investigations stall while he works through it. His manager asks whether any team has used a coding agent to build its own tooling for this, and how.

Anthropic's own security team offers one case. In an article dated May 12, 2026, titled "How Anthropic's cybersecurity team built a threat detection platform with Claude Code," Jackie Bow described her team's approach. Bow was the technical lead for Anthropic's Detection Platform Engineering team.

Her team used Claude Code to build tools for the two problems the analyst faces. The tools automate alert triage, which is the sorting of incoming alerts, and they accelerate investigations. Anthropic also said the tools transform how security analysts work. The analyst can point his manager to Bow's May 2026 account as a first-hand example.